# Questions and answers: running a skill from a Claude Code message

**Who can start a skill?**
Unless its frontmatter says otherwise, both you and Claude can. A Claude Code skill is a set of instructions in a `SKILL.md` file. You invoke it by typing `/skill-name`, and Claude can load it automatically when it is relevant to the conversation. The fields `disable-model-invocation: true` and `user-invocable: false` restrict this: the first keeps Claude from invoking the skill on its own, and the second reserves invocation for Claude.

**How do I make a skill run directly?**
Begin your message with its name. When you send `/deploy staging`, Claude Code runs the `deploy` skill directly.

**What if the name comes in the middle of a sentence?**
In `go ahead and /deploy to staging`, nothing runs directly. Because the slash name follows plain text as a separate word with no punctuation attached, it counts as your permission. Claude can run the skill during its response, and it uses your wording to judge whether you were asking for a run.

**How long does that permission last?**
It applies to the message that contains the name.

**How do I discuss a skill without permitting a run?**
Leave off the slash. A sentence such as `explain what the deploy skill does` mentions the skill and grants no permission.

**Which form suits which intent?**
Use the name at the start when you want the skill to run, the slash name after plain text when you want to allow Claude to run it as part of its response, and the bare name when you are only talking about it.